**Q: Someone at a workshop mentioned teaching AI fluency with "loops." What is that, and who is it for?**

They were most likely referring to the two-loops approach, also called loop-based, which is one of four teaching approaches in Claude Academy's course on teaching AI Fluency. It presents the AI Fluency Framework as nested processes, one strategic and one tactical. More experienced students benefit from it because it reflects real-world complexity, a quality it shares with the non-linear approach, where teaching starts at any competency and moves flexibly between them. Beginners who need structure are better served by the linear approach. Lesson 2 of the course explores the Delegation-Diligence loop, a framework for responsible design and decision-making in AI collaboration.